Sales teams on a Claude Team or Enterprise plan who want to work with Salesforce from inside Claude have a generally available option. The claude.com changelog lists Team and Enterprise as the plans it is offered on, and tags it for the Sales department under Claude's Plugins feature. The plugin is called Salesforce in Claude.